Mei-Ling, a developer at a bicycle manufacturer, is tracing why some agents with genuine credentials are turned away. One request even shows an accepted line immediately followed by a refusal.

The authorization log of the Claude Tag gateway sample (anthropics/claude-tag-wif-gateway-sample) uses three reasons for tokens that verified:

- `unmapped_subject`, logged with the verified subject: no entry matches this agent.
- `organization_not_in_config`, logged with the verified subject: the control subject and `organization_principals` entries name other organizations.
- `service_not_allowed`, logged with the subject, principal and service.

The third explains her pair of lines. It follows the request's accepted line because the token and the mapping passed before the service check failed. The agent was recognized and mapped to a principal, the identity the config assigns it, and the requested service was then refused.